**Reading the object returned when a Message Batch is created**

Submitting work to the Message Batches API means sending a list in the `requests` parameter. Every entry asks for one Message and has two parts: a unique `custom_id` that identifies it, and a `params` object with ordinary Messages API parameters. For a batch of two requests, the reply looks like this:

```json
{
  "id": "msgbatch_01HkcTjaV5uDC8jWR4ZsDV8d",
  "type": "message_batch",
  "processing_status": "in_progress",
  "request_counts": {
    "processing": 2,
    "succeeded": 0,
    "errored": 0,
    "canceled": 0,
    "expired": 0
  },
  "ended_at": null,
  "created_at": "2024-09-24T18:37:24.100435Z",
  "expires_at": "2024-09-25T18:37:24.100435Z",
  "cancel_initiated_at": null,
  "results_url": null
}
```

The object describes the batch as a whole and contains no model output. Its `type` is `message_batch`, and `processing_status` begins at `in_progress`.

Three fields start empty. `ended_at`, `cancel_initiated_at` and `results_url` are all `null` at creation. The two timestamps that do have values, `created_at` and `expires_at`, are 24 hours apart in this example.

`request_counts` tallies requests in five fields: `processing`, `succeeded`, `errored`, `canceled` and `expired`. Both requests are counted under `processing`, which leaves the other four at 0.

One reading of this object is tempting and wrong. A value of 0 for `errored` at this moment does not show that the parameters were valid. The API checks each `params` object asynchronously, and validation errors are returned when processing of the entire batch has ended. To learn early whether a request is well formed, send the same shape to the Messages API before putting it in a batch.